Two components make up Enterprise Frontier Safeguards (EFS), which Anthropic offers in beta to eligible organizations. The first is customer-owned storage: Sealed Safety Data is written to storage that the organization owns. The second is review of Safety Cases by people at that same organization. Because of where the Sealed Safety Data goes, EFS is Zero Data Retention (ZDR) for use of Claude's most capable models, and Anthropic doesn't retain the prompts and responses.